Every Monday, sales operations analyst Kwame exports numbers from Salesforce and pastes them into charts by hand. His manager always asks where a figure came from and how old it is.

Claude's Data template fits this job. A template is a starting point for an artifact, a shareable piece of work that opens beside the conversation. Data builds dashboards, data stories, narrated short videos, and letters from your data platforms or connected apps, like Salesforce. Claude writes the queries, and each chart shows its query and when it was last refreshed, which answers both of the manager's questions.

Kwame can select "Output" in the message box and choose Data. The template is available on Pro, Max, Ultra, Team, and Enterprise plans, not Free. On Enterprise, it turns on by default on November 20, 2026, unless an owner has already saved a setting.